# Memo: consolidating Claude spend reports after the merger

The combined company now uses Claude through several arrangements. This memo sets out how each one feeds the group report through the Usage and Cost Analytics API, which is in beta.

**Reporting code.** The acquired team's collector was written for a Claude Console organization. It can also serve our Claude Enterprise organization, because the endpoints, parameters and response fields are identical for both types. The credential is the part that differs, so the collector needs a credential setting per organization.

**Claude Enterprise.** This organization needs a key with the `read:analytics` scope. Two steps in claude.ai belong to the primary owner, in this order: turn on the Analytics API, then create the key.

**Subsidiaries.** Several subsidiaries are child organizations under one parent. For a report that spans them, the `read:analytics` key has to be created at the parent organization level.

**Chargeback.** Finance asked to bill departments by claude.ai project and project tag. That breakdown of cost and token usage is a Claude Enterprise use, so plan it for the Enterprise organization.

**The design studio.** The studio is on the claude.ai Team plan, and the Admin API isn't available to Team plan organizations. The studio's company also has a Claude Console organization, and the Admin API can be used with that one.

**Cloud workloads.** The data group runs on Claude Platform on AWS, and the research group uses Claude Models on Google Cloud (Anthropic managed). On both, requests authenticate with the platform's own credentials. Neither group should request a Console Admin API credential or an Enterprise `read:analytics` key for those requests.